**Matching a need to a plugin component in the Claude Agent SDK**

To react whenever a tool is used or another event fires, a Claude Code plugin supplies a hook. For connecting an outside tool over the Model Context Protocol, it supplies an MCP server. Handing a particular task to a specialized subagent calls for an agent. A capability that Claude should pick up by itself when the situation fits is a skill. All four can ship inside a plugin, the shareable extension package that the Claude Agent SDK loads into a session.